A ferry company's chat assistant takes requests such as "two of us on the morning crossing." The booking system behind it needs `passengers: int`, a whole number. The developer has started writing a lookup table that turns words like "two" into digits, plus a second step that converts quoted digits to numbers.

Strict tool use on the Claude API addresses the cause. Without strict mode, Claude might fill the field with `passengers: "two"` or `passengers: "2"`, and both are strings. Once the booking tool's definition has `strict: true`, Claude's input follows the tool's JSON Schema and the response contains `passengers: 2`. This type safety is guaranteed when the stop reason is `tool_use`, so the assistant should confirm that stop reason and then pass the value to the booking system.